**`Elicitation` and `ElicitationResult` decisions**

`Elicitation` and `ElicitationResult` are Claude Code hook events that occur inside MCP tool execution. A hook on either one decides through `hookSpecificOutput` with two fields: `action`, which is accept, decline, or cancel, and `content`, which holds form field values. A top-level `decision: "block"` in the JSON output is also accepted, and it declines.